An error report about a Claude Managed Agents session can point at the exact event involved instead of only at the whole session. The Console session viewer, accessible to Developers and Admins, supports this with a deep link. Take the session's Console URL and add `?event={event_id}`, filling in the ID of the event that the reader should see.